**The self-hosted Agent Proxy's secrets file**

The secrets file is a YAML file on the machine that runs the self-hosted Agent Proxy for Claude Code sessions. Each entry names two things: the hosts that the secret may go to, and the place where the proxy reads the secret. That place can be a file, an environment variable, AWS Secrets Manager, or Google Cloud Secret Manager, among others. The proxy reads the secret itself and can then add it as a credential to a session's request.